**Claude Platform on AWS → API keys** is the AWS Console location where keys for the Claude Platform on AWS endpoint are generated. Click **Generate a key** there and copy the key value. The SDK receives the key either from the `ANTHROPIC_AWS_API_KEY` environment variable or from an option passed when the client is created. Keys made in the standard Claude Console at platform.claude.com for first-party API access don't work with this endpoint.